A community forum's administrator pastes the house rules into a prompt and asks a model for a verdict on each post. Two users post the same text, one is removed and one stays, and she has no way to write a test that pins the behavior down.

The Claude Cookbook guide "Content policy enforcement with Claude" moves the verdict out of the model. Claude compiles the policy into rules and extracts typed fields from each piece of content, and a rule engine decides. That engine, `engine.py`, is about 200 lines of Python and a pure function of `(rules, fields, context)`, with no model call and no I/O:

```python
from engine import evaluate

result = evaluate(rules, fields, context)
```

`rules` is the compiled list, `fields` the extracted facts, and `context` the placement facts her code supplies. A compliance team can unit-test it, and the guide credits it as the reason identical content never gets different verdicts.